# Timeline of a price change in the commerce-agents merchant agent

In Anthropic's commerce-agents repository, every merchant write is staged in a ledger until a person approves it. A price-related change passes through these moments.

**1. The target is named.** A product with options is a *family*, and each purchasable combination is a *variant*. Price updates and restocks must name variants. If one names a family id, the executor holds it and points to the variant ids, so raising all sizes by 5% becomes one item per variant. Pausing or activating is looser: either id works, and a family id takes all of its variants off sale or puts them back.

**2. The floor is checked.** Each item's pricing context states, in `min_price_basis`, whether its floor is the item's cost or a store rule. A price update under the floor is refused. A promotion under the floor is staged anyway, because an operator may knowingly decide to clear stock below cost.

**3. The note is written.** A below-floor promotion carries a note that names the item and its floor. The ledger can write it only with each target's `PricingContext`, which is passed as `pricing=` at staging.

**4. The change waits for approval.** During this interval the item's real value may move.

**5. The change is applied, or refused.** At apply, the ledger is passed a `live_value` lookup that returns an item's current value. If the value the change was staged against has since moved, the change is refused, and a note says to re-stage it from the current value.